**Finding which service accounts belong to a workspace**

An organization administrator who wants to see the service accounts that belong to a particular workspace sends a GET request to that workspace's `service_accounts` path in the Claude API:

```
GET /v1/organizations/workspaces/{workspace_id}/service_accounts
```

This operation is named List Service Account Workspace Members and sits among the beta organization endpoints. It works only with an `org:admin`-scoped OAuth access token, not an Admin API key. It responds with 400 when the workspace is archived.